Marcus maintains an internal help-desk bot written in Python. His code has just run the function Claude asked for, and he is unsure where the output belongs. No person typed it, so he is tempted to attach it to Claude's side of the conversation.

In a Claude API tool-use loop the roles are fixed by who produced the turn in the exchange. Claude's response, including its tool requests, goes into the history as an assistant message. The tool results travel back to Claude as a user message. With his own helper functions, each round looks like this:

```python
add_assistant_message(messages, response)
tool_results = run_tools(response)
add_user_message(messages, tool_results)
```

`response` is the message from the Claude API, `run_tools` executes the requested tools and returns their result blocks, and `messages` is the list sent on the next call.